Three separate counters live in a job board's salary-survey tool: one for tokens, one for searches and a stopwatch for running time. They drift apart, and the developer wants a single record of what the agent has used so far.

On Claude Managed Agents (beta), the `session.usage` event is that record. It is a cumulative snapshot of the session, found in the events list and on the session stream, and it carries:

- the session's token totals
- `list_cost`, the tracked cost at public list rates, rounded to whole cents
- `active_seconds`, the running time
- `server_tool_use`, with the request counts `web_search_requests` and `web_fetch_requests`
- `budget`, present only if the session has one

The survey tool should not treat `web_fetch_requests` as a page count. It reads `0`, because web fetch requests are not metered.